# Choosing a Zoom User-Creation Action: A Decision Guide

When an integration creates a Zoom user with `POST /users` (`https://api.zoom.us/v2/users`), the request names an action, and the call returns `user_id` and `status`. The "User and Meeting Creation Chain" guide in the Zoom plugin (anthropics/knowledge-work-plugins repository) lists four actions, each with its own route to activation. Its recommendations can be read as a set of questions.

**Is this standard provisioning?** Choose `create`. Zoom sends the user an activation email, and the user becomes active by clicking the link in it. Until that happens, the guide's example code reports the user's status as `pending`.

**Is an automated system doing the provisioning?** Choose `autoCreate`, which the guide recommends for automated provisioning. The user is created pre-activated, is active immediately and needs no activation email. The guide notes one condition: user type 2 (Licensed) is required for `autoCreate`.

**Is this a custom workflow?** Choose `custCreate`. It creates the user without email, and activation is manual.

**Does the organization use enterprise single sign-on (SSO)?** Choose `ssoCreate`. It creates an SSO user, who is activated by SSO login.

The choice matters for what comes next, because the guide has the integration wait for activation before it creates a meeting for the new user. There are three ways to get past that step: polling `GET /users/{userId}` until the status reads `"active"`, listening for the `user.activated` webhook, or picking `autoCreate` in the first place so that the user is auto-activated.